The remote MCP app is the most common of the two deployment shapes described in Anthropic's `build-mcp-app` skill. It is a hosted streamable-HTTP server whose widget templates are served as resources, and tool results reference those resources. The host fetches the template via `resources/read`, renders it in an iframe sandbox, and brokers messages between the widget and Claude.